The Scalable Capital plugin for Claude, listed in the Claude marketplace on claude.com, gives users a way to review their Scalable account information in conversation. According to its listing, the reviewable items are Scalable portfolios, holdings, performance, cash, transactions, Overnight Savings, fixed-term accounts and market information. This reviewing role sits alongside the plugin's separate functions for managing watchlists and savings plans and for preparing orders.